Fewer turns can mean a task ends sooner, and a more capable model sometimes needs fewer of them. For a developer trying to cut latency on the Claude API, this means the search should not only look downward to smaller models. The Claude lineup above the model now in use holds candidates as well. Sound model selection tests options from above and from below.